**Are `anthropic-version` and `anthropic-beta` mandatory on Get Federation Rule?**

No. On the Claude API's Get Federation Rule endpoint, `GET /v1/organizations/federation_rules/{federation_rule_id}`, both headers are optional. `anthropic-version` is a string, and `anthropic-beta` is an array of `AnthropicBeta` values. A request can send the version header and omit the beta header, like this one:

```bash
curl https://api.anthropic.com/v1/organizations/federation_rules/$FEDERATION_RULE_ID \
    -H 'anthropic-version: 2026-10-21' \
    -H "Authorization: Bearer $ANTHROPIC_API_KEY"
```

What the endpoint does require is the right credential. The bearer value has to be an OAuth access token with the `org:admin` scope, and an Admin API key is not accepted there, whatever the environment variable is called.